Claude in Chrome is described by Anthropic as a Google extension, and it carries a commitment about data. Anthropic states that the use of information received from Google APIs will adhere to the Chrome Web Store User Data Policy. The statement specifies that this adherence includes the policy's Limited Use requirements.